**Switch models when a message is flagged** is the toggle that controls automatic model switching, the feature that re-runs a flagged Claude Opus 5.6, Opus 5.5, or Opus 5 request on a less capable model. It is on by default and can be turned off anytime. In Claude, the toggle is under **Settings > Capabilities**. In Claude Code, it is under **Config > MODEL & OUTPUT**.